A finance-tools developer built a chart showing each workspace's allowance as a percentage of the company-wide one. It ran well until one row crashed the script, because the number he was dividing by was empty.

That empty number is a valid answer from List Workspace Rate Limits (`GET /v1/organizations/workspaces/{workspace_id}/rate_limits`), a beta endpoint of the Claude API. Each item in an entry's `limits` array has `value`, the workspace's figure for a limiter type such as `requests_per_minute`, and `org_limit`, the organization-level figure for the same limiter type, included for reference. `org_limit` is a number or `null`, and it is `null` when the organization has no limit configured for that limiter type.

The field saves him a separate lookup of the organization's figure, but his script has to check for `null` before dividing. For such rows the chart can show the workspace's `value` alone, with a note that no organization limit is configured.